"To be safe, I'll send the grading checklist and then a normal chat instruction as well," writes a developer building a seating-chart generator for a wedding-planning app. A teammate asks whether starting the agent twice is really intended.

It is not. A session, meaning one run of an agent in Claude Managed Agents, takes a single kind of kickoff, and the two options are never combined:

- `user.define_outcome` with a rubric, a list of explicit criteria that can each be graded. This is the default when the job is one deliverable.
- `user.message`, used for conversational sessions, for agents answering a stream of questions or requests, and for runs that change records in outside systems.

A finished seating chart is one checkable deliverable, so the developer keeps `user.define_outcome` with its rubric and drops the `user.message` kickoff.